**The Console says Safety Case and Transcript storage is optional. Can I skip it?**

*Turning on Enterprise Frontier Safeguards for a Claude Platform on AWS workspace, and I'd like to fill in as little as possible.*

Fill this one in, whatever the label says. Enterprise Frontier Safeguards (EFS, in beta) requires a bucket under **Safety Case and Transcript storage**, even when the Claude Console marks the setting optional. It tells Anthropic where to send Transcripts and Safety Cases so that your team can read them.

An empty setting can go wrong in two ways: the save might fail, or it might leave Anthropic Human Review (review of prompts and responses by a small, specialized Anthropic team) turned on. If the setting doesn't appear at all, contact your Anthropic account team before saving.